**Claude can't find the files in a carried-over project**

Marek's thesis project survived his university's Claude Desktop third-party (3P) change, but tasks see no chapters. The automatic copy of earlier third-party sessions ran on a version before 5.11492.0. On the project's page he clicks the **Folder** row, expands the folder, and sees **Empty folder**. His original folder and files are still where they were.

1. Close the dialog. Next to **Folder**, click **Add**, then select **Choose a different folder**. If **Choose a folder** shows instead, select that first.
2. Select the original folder.
3. Click the **Folder** row and expand both folders, which can share a name. Click the **x** on the one showing **Empty folder**.

New tasks now work in the original folder. Sessions copied with the project keep using the empty one, so Marek starts a new task. He repeats the steps for each affected project.